A developer building a chat window for a bike shop's inventory agent wants to construct each outgoing user message by hand, but she keeps guessing which properties the compiler will demand. The TypeScript Agent SDK (`@anthropic-ai/claude-agent-sdk`) defines the shape as `SDKUserMessage`, its user input message type. Three fields are required: `type`, which is always `"user"`; `message`, a `MessageParam` from the Anthropic SDK; and `parent_tool_use_id`, which is a string or `null`. Because `parent_tool_use_id` is required, she writes `null` and does not omit it.

```typescript
const message: SDKUserMessage = {
  type: "user",
  message: { role: "user", content: "Which tire sizes are running low?" },
  parent_tool_use_id: null,
};
```

Everything else is optional: `uuid`, `session_id`, `agent_id`, `pasted_content`, `isSynthetic`, `shouldQuery`, `client_composed`, `tool_use_result`, `priority`, `origin` and `inline_pastes`.